`Agent(AgentName)` is a Claude Code deny rule that stops Claude from starting one subagent, matched by name, with the Agent tool. `Agent(Plan)` and `Agent(my-custom-agent)` are examples. Dropping the name gives the bare `Agent` deny rule, which is broader: it keeps Claude from using the Agent tool to start the built-in subagents or your custom subagents.

```json
{
  "permissions": {
    "deny": ["Agent(Plan)"]
  }
}
```